A coffee roaster's intranet has a search index, and its developer must decide which attributes of each Claude add-on become the record ID, the title and the date.

The list response of the Plugins API for Claude Enterprise (`GET /v1/organizations/plugins`) returns plugin objects in `data`, next to a `next_page` token. Trimmed to the relevant fields:

```json
{
  "data": [
    {
      "type": "plugin",
      "id": "plugin_01Hq3vX8kZcN2mB7pR4tY9wL",
      "name": "sales-toolkit",
      "display_name": "Sales Toolkit",
      "description": "Account research and call prep for the sales team.",
      "manifest_version": "1.4.0",
      "created_at": "2026-09-01T17:04:11Z",
      "updated_at": "2026-09-15T14:12:30Z"
    }
  ],
  "next_page": "page_xK9f2LqT7vNw3pRzBd8sHy"
}
```

The `plugin_`-prefixed `id` suits the record ID, `display_name` the title, `description` the searchable text and `updated_at` the date. The call accepts an Enterprise Admin API key with `read:plugins`; Claude Console organizations and those with HIPAA readiness enabled cannot make it.